A data-analysis agent on Claude Fable 5.1 passes its history through middleware that sometimes trims old messages or edits the tool list. The developer can't tell when earlier reasoning gets discarded, and wants to decide what happens when the history has been altered.

The `thinking-binding-controls-2026-08-01` beta header gives both visibility and control over thinking blocks, the reasoning blocks replayed from earlier turns.

For visibility, the response gains an `input_transformations` field that reports dropped thinking blocks. The agent can log this field.

For control, the header allows setting `prefix_mismatch_behavior`. On Claude Fable 5.1, the API checks that nothing before a replayed thinking block has changed, meaning `system`, `tools`, or an earlier message. `prefix_mismatch_behavior` picks the outcome for blocks that fail this check: reject them or drop them. The developer sends the beta header on the agent's requests and chooses the outcome that suits the middleware.